Developer API keys suit two situations on the Claude API: a server that has no identity provider, and a tool that asks for a key. An identity provider is a service that gives a workload a signed token saying what it is. One such key reaches one workspace or several. In the Claude Console it is called simply an "API key" and is listed on the **API keys** page.